The optional Continue with Claude page has two content requirements. It carries one button, labeled with any of the allowed phrases, and it shows your product's name. A connector developer can display the page when Claude's request includes `idp_hint=claude`, in sign-up with Claude (beta), so that people see the site before Claude's approval page. The name matters because a visitor might have come from a plugin, meaning a bundle of connectors and tools, that someone else published.